**Q: I like how the Explanatory Output Style plugin works and want to build my own style for Claude Code, but mine has nothing to do with coding. Should I copy its approach?**

The plugin's README, in Anthropic's `anthropics/claude-plugins-official` repository, points the other way. It says that output styles involving tasks besides software development are better expressed as subagents than as SessionStart hooks, which are the mechanism that this plugin uses to inject instructions into every session.

The README states the difference in one sentence: "Subagents change the system prompt while SessionStart hooks add to the default system prompt." A hook leaves the default prompt in place and adds to it. The README links to the subagent documentation at https://docs.claude.com/en/docs/claude-code/sub-agents.